**`name` and `source` in a Claude Code marketplace plugin entry**

`name` and `source` are the two required fields of a plugin entry, meaning an object in the top-level `plugins` array of a Claude Code `marketplace.json`. `name` identifies the plugin. `source` is a string or an object that says where Claude Code fetches the plugin. An entry also accepts every field of the plugin manifest, `plugin.json`, except the directory listing fields. Examples of accepted manifest fields are `description`, `version`, `author`, `commands`, and `hooks`.